**Q: So our embedded Zoom meeting loads, but we aren't getting HD video. Any idea what we might have left out?**

Check your SharedArrayBuffer setup. In the Zoom Meeting SDK for Web, SharedArrayBuffer is required for three features: HD video, gallery view and virtual backgrounds. The `zoom-meeting-sdk-web` skill, from the partner-built Zoom plugin in anthropics/knowledge-work-plugins, gives a direct fix for HD video that isn't working, which is to enable the SharedArrayBuffer headers. The skill also names missing SharedArrayBuffer headers as a common failure point when higher-end meeting features are expected, and it links to `concepts/sharedarraybuffer.md` for this topic.